**I've run enforcement for years and my worry is sign-off. I'm told the ip-legal cease-desist gate shows who has to approve the letter. True?**

True, and it shows two more items. The pre-delivery gate, displayed before the draft in the cease-desist skill of Anthropic's claude-for-legal ip-legal plugin, names the approver taken from the C&D (cease-and-desist) row of the approval matrix in your practice profile, the plugin's configuration file.

It also lists any automatic escalations that the matter triggers, such as a customer, a bigger counterparty, a patent matter or a press-attracting one. The last item is the parallel-path status for marketplace conduct: filed, queued or declined, or "Not applicable" if the conduct is not on a marketplace.